A ski resort's developer has two ideas on her whiteboard. One turns the morning's snow measurements into a short trail report with a single request. The other is a trip planner that looks up lift times, checks lessons and keeps working over many steps. She wonders whether the same Anthropic tool suits both.

The deciding question is who runs the loop. With the `ant` command-line tool, a client SDK or a library, she calls the Claude API herself: her code sends each request and handles each response. That arrangement matches the trail report. Claude Code, the Claude Agent SDK and Claude Managed Agents operate at a higher level and supply three things she would otherwise write: the agent loop, tool execution and the runtime. For the multi-step planner, she looks at the Claude Agent SDK or Claude Managed Agents, since Claude Code is a tool for coding tasks.